`list` and `cards` are two block types in `lesson.json`, the content file of the `k12-lesson-plan-creation` skill in anthropics/k12-teacher-skills. A `list` with `ordered: true` is a numbered sequence such as the problem set or procedure steps; otherwise it is unordered. A `list` with a `label` is a titled enumeration of several discrete items. `cards` hold 2–4 parallel items of roughly equal length, such as exit-ticket sort buckets or tier summaries, and are never used for long or unbalanced items, which belong in a `list`.

```
{type: list, label?, ordered?, items[]}
{type: cards, items[{title, text}]}
```